A DevOps engineer at a media company is drafting the one-time message that hands on-call investigation to Claude Tag. Her first draft says only "look into alerts," and she wonders what is missing.

The message becomes a standing responsibility, an instruction Claude Tag saves for the on-call channel, so it should carry three things. It should name who to mention when something breaks. It should state that Claude waits for a person's approval before a rollback. It should link the runbook and the owner list if they are not already in the channel. Her revised version, sent as a new message, reads: "Investigate each paging alert here. Mention whoever is on call when something breaks. Wait for a person's approval before any rollback. The runbook and owner list are linked below."